The `usage.fallback_credit` field sits in the usage data of a Claude response and lets a developer verify that the fallback credit applied. It is relevant to client-side fallback, the beta SDK middleware on Claude Platform that retries refused requests on listed models. The check is meant for a non-streaming response, so read the field from a request sent without streaming.